Hill-climbing with `/claude-api hillclimb` improves a Claude-powered app through repeated changes and re-runs against a fixed eval, and it requires two bookkeeping habits. The first is attribution: knowing which change produced which effect. The second is a clean record of what was tried. These habits belong to the discipline that determines whether the otherwise simple loop works.